Kenji maintains a skill that drafts release notes for his mobile team. Its summary reads like a catalogue entry: "This skill does release note generation from commit history." He suspects that the wording is part of why his agent uses it unreliably, but he isn't sure what tone to take.

For Agent Skills, the recommended style for the `description` field in `SKILL.md` is imperative phrasing, written as an instruction addressed to the agent. The opening to use is "Use this skill when..." in place of "This skill does..." The reason is that the agent reading the description is deciding whether to act, so the text should tell it when to act. Kenji's revision could begin, "Use this skill when the user wants release notes written from recent commits," followed by the other situations in which it applies.